Thinking, Claude's reasoning before an answer, is on by default in the Messages API. Where a model has thinking off by default, the request enables it by setting the `thinking` field. This Python SDK call sets the field explicitly, using adaptive thinking on `claude-opus-5-6` to show the shape:

```python
client = anthropic.Anthropic()

response = client.messages.create(
    model="claude-opus-5-6",
    max_tokens=16000,
    thinking={"type": "adaptive"},
    messages=[{"role": "user", "content": "What is 25% off $120?"}],
)
```

Each model has its own default and its own set of accepted values for the field.